The storage bucket for Enterprise Frontier Safeguards (EFS, in beta) on Claude Platform can be on Amazon S3 or Google Cloud Storage, in a supported region. For Amazon S3, Anthropic recommends `us-east-1`. The cloud account and region are chosen before setup starts. If an AWS organization blocks outside accounts with resource control policies (RCPs), it should ask early for an exception for Anthropic's AWS account.